The ip-legal takedown skill in anthropics/claude-for-legal lays out a DMCA takedown notice in five parts: a sender address block and date, the recipient, the subject line "Re: Notice of Copyright Infringement pursuant to 17 U.S.C. §512(c)", the six statutory elements numbered or clearly set apart, and a signature line. The recipient is the service provider's designated DMCA agent, who is found through the Copyright Office's DMCA Designated Agent Directory at `https://www.copyright.gov/dmca-directory/`.